Cluster time is booked for Thursday, and a developer at a theater costume-rental company wants Claude calling her catalog's MCP server by Friday. Her last install stalled halfway on a missing dependency.

She is deploying MCP tunnels on Claude Platform (a research preview, with access by request) using the Anthropic Helm chart. Five things must be ready first:

1. A tunnel. She can create one in the Claude Console, or use programmatic access so the chart's setup hook creates it.
2. A way for the chart to authenticate to the Tunnels API, either programmatic (recommended) or manual.
3. A Kubernetes cluster she can deploy to with `helm` and `kubectl`.
4. Outbound connectivity to `api.anthropic.com` (443 TCP) and the tunnel edge (7844 TCP and UDP).
5. At least one running MCP server, reachable from the cluster at an address she lists under `gateway.config.routes`.